A process engineer sees that his defect investigation has stopped after the write-up. The draft had lacked a reference to the violated requirement, so he supplies it and expects the analysis to resume. It stays paused.

He has reached Gate 1 of the `inspection-to-capa` skill in Claude for Manufacturing. The chain announces it this way: "Paused at Gate 1, after step 2. The NCR is a draft. A quality owner confirms four things before step 4 — the finding, the cited requirement, the suspect scope, and the containment plan." NCR here means the nonconformance report.

A missing citation is one reason an NCR is not ready, but it is not the gate itself. Fixing the citation does not unblock the chain. Only the quality owner's confirmation does, so the engineer's next move is to get that person to confirm all four items.